gtm-consent-mode-check, a skill in the Claude marketplace plugin Google Tag Manager Skills by PaidSync.ai, checks Consent Mode v2 in a Google Tag Manager container. Among its checks is whether consent defaults are set on Consent Initialization before any tag. It covers all four consent types, a set that includes ad_storage, analytics_storage and ad_user_data.